**Lecture notes: who decides how much a Claude model thinks?**

*Two mechanisms.* With adaptive thinking, the model chooses how much to think, and the effort parameter steers that choice. With extended thinking, the manual mode of earlier models, the developer sets `budget_tokens`.

*Always-on adaptive models.* Three current models think adaptively at all times. All three have a 1M-token context window and a 128K max output on the synchronous Messages API.

| Model | Default effort (Claude API) | Input / output per million tokens | Reliable knowledge cutoff |
| :-- | :-- | :-- | :-- |
| Claude Fable 5.2 | `high` | $8 / $40 | Jun 2026 |
| Claude Opus 5.6 | `medium` | $4 / $20 | Oct 2026 |
| Claude Sonnet 5.6 | `medium` | $2 / $10 | Oct 2026 |

The most expensive of the three is the only one that defaults to `high`, and it does not have the latest cutoff.

*The Haiku pair.* Claude Haiku 5.5 is adaptive too, with `medium` as its default effort on the Claude API. The legacy Claude Haiku 4.5 is the manual case: it takes `thinking.type: "enabled"` with `budget_tokens`, and it does not support effort.

*A related per-model setting for cost estimates.* The price of a prompt cache read is a fraction of base input price that changes with the model. Claude Fable 5.2 charges 2.5% of $8, or $0.20 per million tokens; Fable 5.1, Mythos 5.1 and Mythos 5.2 share that percentage. Claude Opus 5.6 charges 5% of $4 ($0.20) and Claude Sonnet 5.6 5% of $2 ($0.10); Opus 5.5 and Sonnet 5.5 also use 5%. Other models, Claude Haiku 4.5 among them, charge 10%.